**One apply from prompt edit to live reports**

A solar installer's customers receive energy summaries written by a reporter agent built on Managed Agents. The developer wants a merged prompt change to reach those reports with a single `terraform apply` and no second step.

In the Anthropic Terraform provider, the `agent` argument of `anthropic_beta_deployment` names the agent to run and, optionally, its version. An agent's `version` attribute starts at 1 and increases with each apply that changes the agent. Point the deployment at that attribute:

```hcl
agent = {
  agent = {
    id      = anthropic_beta_agent.reporter.id
    version = anthropic_beta_agent.reporter.version
  }
}
```

Written this way, the apply that changes the reporter also moves the deployment to the new version. If `version` is left out, the deployment stays on its version when the agent gets a new one.